The Client Showcase is a page in the Agent Skills documentation, found at https://agentskills.io/clients. It lists agent products that support the Agent Skills format, an open standard. Each product on the page is a client of that format, meaning an agent that works with Agent Skills. The page offers two controls for viewing its list, labeled Shuffle and Alphabetical.